`bigid-mcp.bigid.cloud` is the address named on the Claude marketplace page for BigID's plugin as the place its connector reaches. The component that makes this connection is the official BigID MCP (Model Context Protocol) connector. It comes as part of the BigID plugin for Claude, which also includes a set of skills for exploring, managing and acting on data.